`repo:your-org/your-repo:*` is the loosened form of `subject_prefix` in an Anthropic federation rule for GitHub Actions, and it is meant for one case only: a rule that must match several event types from the same repository. The wildcard is needed there because the last segment of the identity token's `sub` claim differs among `ref:...`, `environment:...` and `pull_request` events. Whenever you use it, add a `claims.ref` constraint alongside. In all other cases, keep the Workload Identity Federation rule as specific as the workload permits, for example `repo:your-org/your-repo:ref:refs/heads/main`.